Whether entity resolution (merging name variants into one canonical name) improved recall shows up when the same document is scored before and after it. A Python lookup supplies the "after" name, keeping the original when no mapping exists, and a set difference lists the hand-labeled gold names still missed:

```python
canonical = alias_to_canonical.get(e["name"], e["name"])
missed = gold_names - resolved
```

Here `e` is an extracted entity and `resolved` is the document's set of normalized canonical names. Resolved recall can drop when a verbose canonical form such as "Neil Alden Armstrong" is absent from `alias_map.json`; extending that map fixes this scoring artifact. The comparison comes from the Claude Cookbook knowledge graph guide.